**A repository rule can loosen organization review**

Adding a protected-file rule to one repository's `.claude/approvals.yml` can backfire: under Claude Approvals, that rule can take the place of a stricter rule set for the whole organization. This applies to the rule written without `reuse` so that approvals stop counting once a push edits review-controlling files. Organizations with shared rules should write it using patterns such as `"org:*/REVIEW.md"`, mark it `nested: inherit`, and add it to the organization policy instead.